**Q: `server_tools.supported` is `true` for my model in Claude's Models API. So all server tools work, web fetch included?**

That reads too much into it. The `server_tools` entry in a model's `capabilities` object covers two tools only: web search and code execution. It says nothing about other server tools, such as web fetch.

`server_tools.supported` is `true` when the model accepts at least one of those two. To learn which, check `server_tools.web_search.supported` and `server_tools.code_execution.supported`. Each of these is `true` when the model accepts at least one version of that tool. It may not accept every version, so the flag alone doesn't confirm the particular tool version in your request.